`enabled` is the Claude Tag setting that controls whether Claude is on in a Slack channel. To turn Claude on in an approved channel with the Claude Tag API (beta, Claude Enterprise organizations only), set up the channel with `enabled` set to `true`. The C# and Go SDKs spell the field `Enabled`. A channel that is already set up keeps its other settings.